**I've shipped a few Zoom Meeting SDK integrations on Windows. My assumption is that `QUERY` outputs a summary document, same as smart summary. Correct?**

No, the asset differs. `QUERY` is the AI Companion feature for AI Q&A about the meeting, and the asset listed for it is a transcript. The summary document belongs to `SMART_SUMMARY`, a separate AI Companion feature. Both pairings come from the Windows Meeting SDK AI Companion guide in the partner-built Zoom plugin for Claude. To work with the Q&A feature, call `GetMeetingAICompanionQueryHelper()` on the `IMeetingAICompanionController`, which gives you an `IMeetingAICompanionQueryHelper`. That helper is marked as current.